**Retrospective log: Anthropic's first configuration search on tau2-bench retail**

On September 6, 2026, Anthropic ran the Claude API skill's `hillclimb` command, an automated search for a cheaper or better configuration, on a retail conversational agent with prompt caching on. Pass rates are on 57 held-out tasks, which the search never read. The models are the earlier Claude Opus 5 and Claude Sonnet 5.

| Entry | Change | Passed | USD per task | Outcome |
| --- | --- | --- | --- | --- |
| Start | Claude Opus 5, default effort | 76.0% | $0.142 | Baseline |
| 1 | Effort to `low` | 77.2% | $0.119 | Kept |
| 2 | Claude Sonnet 5 at `low` | 75.4% | $0.055 | Kept |
| 3 | Look up orders after login | 79.8%, later 74.3% | Cost-neutral | Left in |
| 4 | Transfer to a human only when asked | 71.9% | | Reverted |

**What saved money.** Entry 1 was 17% cheaper, with 34% fewer output tokens and no change in calls. Entry 2 brought the saving to 61%.

**What looked good and faded.** Entry 3 stopped the agent from asking for an order ID. The turn it freed became another lookup turn, so cost stayed put, and the two-run score of 79.8% dropped on three fresh runs.

**What backfired.** Entry 4 repaired the 3 cases it aimed at and broke 10 more, where a generic "say what you can and can't do" template appeared.

**How it ended.** Claude Sonnet 5 at `low` with the entry 3 prompt confirmed at 74.3%. That cleared the pre-set 2-point band by 0.14 of a task but missed the search's registered floor of 43 of 57. Its five runs ranged from 42 to 46 passes, where the baseline's stayed at 43 to 44. On this workload, turn count and the cached prefix re-read each turn determined cost, and rewording did not.